**How do I look up a single credential in a Claude Tag Bundle, and will I get the secret back?**

Use the Get Bundle Credential endpoint in the Claude API's beta Claude Tag organization API. Send a GET request that names both the Bundle and the credential:

```
GET /v1/organizations/claude_tag/bundles/{bundle_id}/credentials/{credential_id}
```

A Bundle credential is a secret that the Bundle holds for an outside service. The endpoint returns one such credential as a `BetaClaudeTagBundleCredential` object, but it never returns the secret itself. You can use the call to check which credential an identifier refers to, for example by reading its `display_name`. It can't recover a token that you have lost.